In Anthropic's Claude for Financial Advisors plugin, alts-brief is the skill that summarizes a client's alternative investments before a meeting, and it does no forecasting of NAV (net asset value) or IRR (internal rate of return). Its instructions tell Claude to report only actuals, as reported by the platform the data comes from, such as iCapital, Addepar or CAIS. Claude is never to estimate a future NAV, project an IRR, or look forward in any other way.